After moving a chat to another model, the developer of a bird-identification app finds an empty list in the response and wonders whether something failed to load:

```
"input_transformations": []
```

On the Claude API this is the good result. After a model switch, `[]` means that the earlier `thinking` blocks, which carry the previous model's reasoning, were kept.

It is what comes back when Claude Opus 5 or Claude Fable 5 blocks are replayed to Claude Fable 5.1. It was also observed on the Claude API for Claude Sonnet 5.5 to Claude Opus 5.5 on 2026-10-14, and for Claude Opus 5.5 to Claude Fable 5.2 on 2026-11-25.

A switch to a model that cannot read the blocks looks different. With the preserved-thinking beta header on, each lost block is reported as `thinking_dropped` with the reason `model_binding_mismatch`, so send that header when testing a switch.